**`memory_20250818` plus `clear_tool_uses_20250919` in Python**

On the Claude API, `memory_20250818` is the tool type of the memory tool, and `clear_tool_uses_20250919` is the context editing strategy that clears old tool results. Using them together means enabling both in the same request. Context editing is in beta, so this Python SDK example calls `client.beta.messages.create` and passes `context-management-2025-06-27` in `betas`:

```python
response = client.beta.messages.create(
    model="claude-opus-5-6",
    max_tokens=4096,
    messages=[{"role": "user", "content": "Hello"}],
    tools=[{"type": "memory_20250818", "name": "memory"}],
    betas=["context-management-2025-06-27"],
    context_management={"edits": [{"type": "clear_tool_uses_20250919"}]},
)
```